Up to 72 hours can pass before an updated Office add-in manifest reaches users, against 24 hours for a fresh deploy. That delay belongs to the service-side cache (M365 Admin Center → Exchange Online → client), and the remedies are to wait or to redeploy under a fresh `<Id>`. A second cache sits on every machine in the Office app's Wef folder, holding until an app restart or sometimes longer, and clearing its cached manifests resets it. The `debug` command of Anthropic's claude-for-msft-365-install plugin names these two layers as the causes of stale Claude for Office config.